Workload Identity Federation (WIF) lets pods in a self-managed Kubernetes cluster authenticate to the Claude API with projected service account tokens. Such a token is an OpenID Connect (OIDC) JSON Web Token (JWT) that the cluster signs for every pod. The cluster's API server plays the part of the OIDC issuer. Self-managed here covers kubeadm, k3s, OpenShift and on-premise distributions, all of which sign these tokens for their pods.